**Can't locate the automatic tool loop helper in Anthropic's Rust SDK. Is it under a different name?**

It isn't renamed; the Rust SDK doesn't have a tool runner. That helper, a beta feature that runs tools when Claude calls them, handles the request/response cycle and manages conversation state, is available in the Python, TypeScript, C#, Go, Java, PHP and Ruby SDKs.

In Rust, use the manual tool-use loop. Your own code handles Claude's tool calls, the tool results and the conversation management. Runner-specific techniques from other languages, such as Python's `runner.generate_tool_call_response()` or PHP's `pushMessages()`, don't apply in Rust because no runner exists to call them on. The manual loop is the same approach recommended elsewhere for human-in-the-loop approval, custom logging or conditional execution.